Whatever follows `-d` in a cURL call to the Claude API's `/v1/messages` URL is a JSON object, with fields like `model`, `max_tokens` and `messages`. Writing valid JSON is half of the requirement, because a raw HTTP request must also announce the format of its body in a header. The required declaration is `Content-Type: application/json`, the first header line in this call to Claude Opus 5.6:

```bash
curl https://api.anthropic.com/v1/messages \
  -H "Content-Type: application/json" \
  -H "x-api-key: $ANTHROPIC_API_KEY" \
  -H "anthropic-version: 2026-10-21" \
  -d '{"model":"claude-opus-5-6","max_tokens":16000,"messages":[{"role":"user","content":"Write a haiku"}]}'
```